`claude_project_id`, the claude.ai Project dimension for Claude Enterprise organizations, can be null even after you group by it on the Claude API's beta endpoint `GET /v1/organizations/analytics/usage`. Four kinds of usage have no value: usage outside a Project, usage from products that do not record a Project, most usage from before Project IDs were captured, and some usage that had no Project assigned when it ran. The field is also null whenever `claude_project_id` is absent from `group_by[]`.